"Edit Widget" swaps which custom Claude widget appears in a Home Screen spot: touch and hold the widget, tap "Edit Widget," and choose another. Resizing also begins with touching and holding the widget, followed by tapping a size. In the small size, a custom widget can appear in StandBy, in CarPlay, and on an iPad Lock Screen too. Custom widgets in Claude for iOS are in beta on Pro, Max, and Ultra.